A meal-kit company's app has three jobs to assign: sorting customer messages, writing recipe cards and planning seasonal menus. The developer wants to know what separates the candidates.

Size does not. Claude Opus 5.6, Claude Sonnet 5.6 and Claude Haiku 5.5 each offer a 1M-token context window and 128K tokens of maximum output on the synchronous Messages API, and each defaults to `medium` effort on the Claude API.

Base prices per million input / output tokens differ widely: $4 / $20 for Opus 5.6, $2 / $10 for Sonnet 5.6, and from $0.10 / $0.50 for Haiku 5.5. The reliable knowledge cutoff is October 2026 for Opus 5.6 and Sonnet 5.6, and June 2026 for Haiku 5.5. All three use adaptive thinking, where the model decides how much to think, and it is always on for Opus 5.6 and Sonnet 5.6.